**Why doesn't my mod's new message look apply while Claude is asking me to approve something?**

That delay is expected. In the Desktop app's Code tab, a new message style from a Claude Code mod waits while a permission prompt or a question from Claude is on screen. The message style is the `style` object passed to `$.theme.set`, which gives messages their own bubbles, font, and text size.

Answer the prompt or the question to see the style. The permission prompt and the questions Claude asks in a dialog keep the app's own look either way, because a message style doesn't cover them. If the style is still missing after you answer, check other causes, such as a rejected `$.theme.set` call or a Claude Code version before v2.1.329.